**Is there required text for the reply to a wait call, or can I write anything?**

The Claude API doesn't check it, but Anthropic recommends wording that tells Claude how the wait ended. This applies to the `wait` tool used with async tools on supporting models. Choose the `content` by what your message carries. A late result is output sent afterward for an earlier call.

When the message includes a late result, running or final, use `A result arrived.` When it has none and a call is still running, use `No news. The wait ended after {seconds} seconds.` When it has none and nothing remains running, use `No call is running.`

Replace `{seconds}` with the whole seconds you left the wait call unanswered, or `0` if you answered without holding it.